**Flat, steep and mixed effort curves**

The effort curve is the result of a Claude API effort sweep: quality and cost measured on the same samples at each `output_config.effort` setting. It has three readings. Flat means the lower setting does this workload's work. Steep means the higher setting is earning its cost, now established as a measured number. Mixed means some tasks flipped between settings, and the analysis should name which ones.